**Letting a scheduled Cowork task delete files without asking each run**

A scheduled Cowork task prompts before it deletes files in one of its own folders. On third-party (3P) deployments, people gained a way on 2026-11-10 to let subsequent runs delete there with no further prompt: the "Allow for 30 days" choice, new in Claude Desktop v5.1231.0. A different length of time, or removal of the choice by way of `0`, is configured with `mcpScheduledTaskApprovalLifetimeDays`.